Support teams that want Claude's help with sorting tickets, managing escalations, drafting replies, researching customer questions and writing knowledge base articles have a plugin from Anthropic aimed at those five jobs. Cowork, Anthropic's agentic desktop application, is the product it was mainly designed for, but Claude Code can run it too. It is called the Customer Support plugin, and it lives in the GitHub repository anthropics/knowledge-work-plugins.